A call from a Claude app eval can still be running in the background after the runner has marked its case as a timeout. This happens because the mechanism that timed it out has no power to abort the request itself. That mechanism, the per-case wall-clock ceiling on total case time, does two things only: it frees the slot for another case and prevents more retries of this one.